# When the secret breaks between the vault and the request

A Claude Compliance API client usually loads its key from stored configuration and puts it in the `x-api-key` header. Several things can go wrong along that path, and the response shows which one did. Take this request to the Activity Feed:

```http
GET /v1/compliance/activities
x-api-key: sk-ant-api01-...
```

**The header never gets sent, or holds a key of another type.** The Compliance API uses two key types: the Compliance Access Key (`sk-ant-api01-...`) and the Admin API key (`sk-ant-admin01-...`). With no key, or with some other kind, the answer is a 404 (Request not authenticated), not a 401. Every endpoint behaves this way except organization settings and Security posture.

**The value was cut short or changed in storage.** The response is a 401 of type `authentication_error` with the message `API key is invalid.`, meaning the value matches no usable key. Compare what the client sends with the secret saved at creation. The full secret is displayed a single time, so a bad stored copy cannot be corrected by viewing the key again, and a new key is required.

**The value arrived intact but the key is no longer usable.** This is also a 401 `authentication_error`. `API key has been deactivated.` points to a disabled or deleted key, and `API key has expired.` points to a Console Admin API key whose expiration date has passed.

**The value arrived intact and the key works.** A 403 with `permission_error` and a missing-scopes message shows that the key authenticated. Storage is not at fault; the key lacks a scope this endpoint accepts.